In the now-closed Claude Science desktop app, `config.toml` holds the settings that admins can deploy through device management. It sits in the app's default data folder:

```
macOS and Linux: ~/.claude-science/config.toml
Windows:         %USERPROFILE%\.claude-science\config.toml
```

No key in `config.toml` is required, and the app starts normally on a computer where the file does not exist at all.